**Q: For competitor research, I assume Adspirer looks at public ad libraries. Have I got that right?**

You have. The Adspirer Ads & Performance Marketing Agent, listed as a plugin on the Claude marketplace, gets its competitor ads from the public ad libraries, which are openly viewable collections of ads. According to its listing, it can pull any brand's live ads from those libraries. The point is to see which ad creative that brand is running and which angles, meaning the messages or approaches, it is using. The listing calls this feature competitor ads research.